Every Friday, a park ranger pastes the same long set of instructions into a new conversation so that Claude will write up her trail inspection notes in her preferred layout. She keeps the text in a notepad file just for this.

A skill replaces the notepad file. In Claude Desktop connected to Claude for Government, a skill teaches Claude one task the user's way, set up once and reused. If her organization allows it, she opens **Plugins** in the sidebar, selects **Add** under **Skills**, and either writes the skill or uploads one. It then appears in her list.

The next time she asks for a trail write-up, Claude can load the skill on its own, because the request is something the skill covers. Skills that she adds this way stay on the computer where she added them.